**Configuration review: Claude Desktop on 3P with Claude Models on Google Cloud (Anthropic managed)**

These review notes cover a connection to Claude Models on Google Cloud (Anthropic managed), the Claude API operated by Anthropic with billing through Google Cloud. Devices need Claude Desktop 19.9903.0 or later, or 19.28495.1 or later for in-app Google sign-in. Each note pairs a configured value with the errors that would send you back to it.

**Claude workspace ID.** Compare it with the Claude Console under **Settings > Workspaces**. An HTTP 400 such as `Invalid workspace ID` calls for exactly this comparison, along with a check of the project ID and model ID.

**Google Cloud project ID and model ID.** Reread both, since they also come up for HTTP 404. A 404 means confirming the project ID, workspace ID, and model ID, and then confirming that your organization has access to the model. A correctly typed ID such as `claude-sonnet-5-5` settles only the first part of that check.

**OAuth client ID and secret (in-app Google sign-in).** Treat them as a pair. `Token exchange failed` asks whether the secret belongs to this client ID. An `invalid_client` error under this method asks whether the client ID itself is right.

**GCP credentials file path (credentials file method).** Two separate errors lead to the file. One that names the credentials file calls for confirming that the file exists at that path on the device. `invalid_client` concerns the contents: the file needs to hold valid Google credentials.

Note the authentication method before acting on `invalid_client`, because the check differs between in-app Google sign-in and a credentials file.